**One more image per release once copying is on**

Turning on file copying for self-hosted Claude Managed Agents on Kubernetes, part of the preview Files API, adds an image that has to be built again from each new release's archive, because sandbox pods depend on it to start. Reuse the `$REGISTRY`, `$TAG` and `$PLATFORM` values from the other image builds, change to the archive's top directory, and run:

```bash
docker buildx build --platform "$PLATFORM" -f kubernetes/filesync/Dockerfile -t "$REGISTRY/cma-filesync:$TAG" --push .
```

The pushed image is named `cma-filesync`.